**I'm new to this. When my self-hosted worker picks up a Claude Managed Agents session "in process", what actually runs the agent's tools, and where do the files go?**

The worker itself runs them. In process is one of the two placements for sessions in self-hosted Managed Agents (beta): whichever worker claims a session also executes that session's tool calls, with no separate sandbox launched for it.

Files go into one shared working directory, such as `/workspace`. Sessions handled by that worker use the same directory rather than getting a fresh filesystem each. The quickstart's single `ant` CLI worker is set up this way. When you need stronger isolation than a shared directory offers, switch to the sandbox-per-session pattern, where a poller starts a fresh sandbox for each claimed session.